**Fiscal.ai and audit-ready equity research**

Fiscal.ai's listing on the Claude marketplace states what its data is meant to support. When Fiscal.ai's fundamental data is combined with market quotes, both historical and current, the listing says the result enables grounded, audit-ready equity research with "unmatched speed". The description of the research as grounded and audit-ready, and the claim about speed, are Fiscal.ai's own wording in that listing.